On the first of every month, Olu, who administers his company's Claude API account, copies consumption and spending figures into a spreadsheet for the finance team. He would prefer a script that pulls the numbers and does the analysis.

The Admin API is the route for this, and the Claude Cookbook has a recipe devoted to it. The "Usage & cost Admin API cookbook", dated August 2025, shows how to programmatically access and analyze Claude API usage and cost data through the Admin API. It covers both halves of Olu's chore, since it deals with getting the data and with analyzing it, for usage as well as cost. He can find it in the Observability category at platform.claude.com/cookbook and use it as the starting point for his monthly script.